**SSO profile already exists. How do I get Claude Code on Bedrock to use it?**

Two steps: sign in to the profile, then name it in the `AWS_PROFILE` environment variable. Substitute your real profile name for `your-profile-name` before you run anything.

Bash or Zsh:

```bash
aws sso login --profile=your-profile-name

export AWS_PROFILE=your-profile-name
```

PowerShell:

```powershell
aws sso login --profile=your-profile-name

$env:AWS_PROFILE = "your-profile-name"
```

The sign-in goes through IAM Identity Center in your browser and yields temporary credentials, which Claude Code obtains through the default AWS SDK credential chain when it calls Amazon Bedrock.